A bakery owner, Imani, needs flour and butter delivered right away, but the cake boxes from her packaging supplier can wait until next week. Both sit on the same restock list, and she does not want to say yes to everything at once.

In Anthropic's Small Business plugin, the inventory-planner skill tells Claude to seek approval for purchase orders per vendor, not per buy list (the full list of items to restock). The skill explains that an owner may want one vendor's order today and another's next week, using the suppliers Ferguson and Watsco as its example, and that forcing an all-or-nothing yes gets a no.

For Imani, the ingredient supplier's order and the packaging supplier's order are separate decisions. She can approve the first now and leave the second for later.